**What's the smallest thinking budget I can give Claude Opus 4.5? I want quick answers, so `max_tokens` is 1,024 and I figured the budget could match it.**

That pairing gets a 400 error. For extended thinking on the Claude API (thinking type `"enabled"`), `budget_tokens` has a floor of 1,024 tokens, and anything under it is rejected with a 400. Without interleaved thinking, the budget must also be strictly lower than `max_tokens`, and an equal or higher value is rejected the same way. With the smallest budget of 1,024, `max_tokens` therefore has to be above 1,024. Setting `max_tokens` to 2,048 with a budget of 1,024 satisfies both rules. Extended thinking is a deprecated setting meant for earlier models such as Claude Opus 4.5.